**Q: Why does the `/kb-article` skill in Anthropic's customer-support plugin care so much about search, and what does it actually do about it?**

The skill gives its reason directly: "Articles are useless if customers can't find them." It therefore says to optimize every knowledge base article for search. During drafting, it tells Claude to apply four practices: write the title in customer language, open with a plain-language sentence, include exact error messages, and add common synonyms. Its keyword guidance explains that customers copy-paste error text into search, prefers "can't log in" to "authentication failure", and gives synonym pairs such as "delete/remove" and "export/download".